**Our on-call folks get the risk detection emails fine, but there's nothing to click to reach the console. Is the link something we have to turn on? We host Claude Managed Agents ourselves.**

Yes. The link depends on the server's `console.url` setting. Set `console.url`, then apply the change, and risk detection emails get their link to the console.

The value has to be an `https` address made of only the scheme, host, and port. If it isn't, the server log tells you. The message `console.url is not an https URL` means you need an `https` address, and `console.url carries a path` means you should remove everything beyond the scheme, host, and port.